Two questions about a trial's laboratory work need answers in the protocol: whether tests such as diagnostics are commercially available or under concurrent development, and how the work stands on compliance with the Clinical Laboratory Improvement Amendments of 1988, known as CLIA. A trial for which CLIA compliance is not required still gives a short explanation of the reason. Both prompts belong to Section 8.2, Safety and Other Assessments, of the protocol template that comes with the clinical-trial-protocol skill in Anthropic's anthropics/healthcare repository.